Porting a toolset configuration for Claude Managed Agents (beta) from JSON to another SDK language involves some renaming. The field that controls whether a tool's calls need confirmation, `permission_policy`, becomes `permissionPolicy` in Java and PHP and `PermissionPolicy` in C# and Go. Developers using C# or Go also capitalize three more fields: the array of per-tool entries is `Configs`, the tool identifier is `Name`, and the optional matching field is `Type`.